`BetaUserMessageParam` is the user message type for beta Claude API requests in the Anthropic C# SDK. It takes the place of `UserMessageParam` whenever the call goes through `client.Beta.Messages.Create` with `using Anthropic.Models.Beta.Messages;`. The same request names its beta flag in the `Betas` property; `<beta-flag>` below is a placeholder for the flag of the feature in use.

```csharp
using System;
using Anthropic;
using Anthropic.Models.Beta.Messages;

AnthropicClient client = new();

var response = await client.Beta.Messages.Create(new MessageCreateParams
{
    Model = "claude-opus-5-6",
    MaxTokens = 4096,
    Betas = ["<beta-flag>"],
    Messages = [ new BetaUserMessageParam { Content = "..." } ],
});

Console.WriteLine(response);
```